The Modern Web Guidance plugin in the Claude marketplace works across frameworks, and its listing names React, Vue and Angular. Its guidance is framework-agnostic, meaning that it is not tied to any one of them. The plugin adapts that general guidance to the specific setup of the user whose coding agent is doing the work.